To build a suitable input form, check a user's answers before they are sent, and guide the user along the way, an MCP client needs a description of the response the server expects. In form mode elicitation under the 2026-07-28 Model Context Protocol specification, where the request sets `mode` to `"form"` or leaves it out, the server supplies that description using a restricted subset of JSON Schema. The required parameter that holds it is `requestedSchema`:

```json
"requestedSchema": {
  "type": "object",
  "properties": {
    "age": { "type": "number", "minimum": 18, "description": "Your age" }
  }
}
```